When a new model arrives at an investment firm, it starts from everything the firm has already built: a memory of past work, evals that score an agent's work, methods written down as instruction sets called skills, and connected data. The firm owns all of it, and its teams keep refining it in the course of their work. These are the four requirements that Anthropic's guide "The AI investment firm" sets for Claude to extend senior people's methods across more names, deals and decisions.